**How a suspended MCP subscription recovers or ends**

Once an MCP server has paused webhook delivery because of repeated failures, the outcome depends on the client. Left alone, a subscription with a finite lifetime lapses when its TTL runs out. One granted no expiry never lapses that way, so the server is allowed to drop it after sustained failure and should try to POST a `terminated` envelope announcing the end. Delivery comes back when the client signals that it is alive: in the MCP Events Extension (SEP-3415, created 2026-10-05), a successful `events/subscribe` refresh restores `active: true` and restarts retries of pending events.